The history swap in on-demand compaction (Claude API beta, header `compact-2026-09-04`) replaces summarized messages with the signed `compaction` block, and the API does not catch every way of getting it wrong. A later request sent without the block can succeed, in which case Claude receives no summary. Summarized messages left after the block can also be accepted, and the API then passes them to Claude again. An error-free response is therefore no confirmation that `messages` was rebuilt properly.